**When `parentSettingsBehavior` isn't needed**

`parentSettingsBehavior` is the Claude Code managed setting that, with the value `"merge"`, layers Claude Desktop's policy under Claude Code's own policy. It doesn't need to be set when a Code session (the embedded Claude Code interface in Claude Desktop on third-party, or 3P) has none of four sources: a `managed-settings.json` file, an OS configuration profile for Claude Code, a Windows registry policy under `HKLM\SOFTWARE\Policies\ClaudeCode`, or server-managed settings. In that situation Claude Desktop's policy applies automatically.